A developer is building an admin screen for a media team. After picking one video channel from a list, an editor should be able to view it, change it or remove it, and the developer needs the matching calls.

The Zoom Video Management API addresses a single channel by its ID in the path. The Zoom plugin for Claude, a partner-built plugin in Anthropic's knowledge-work-plugins repository, inventories these operations:

```
GET    /video_management/channels/{channelId}           # getChannelDetail
PATCH  /video_management/channels/{channelId}           # UpdateVideoChannel
DELETE /video_management/channels/{channelId}           # DeleteChannel
PATCH  /video_management/channels/{channelId}/actions   # channelActions
```

GET returns the channel's details, PATCH updates the channel and DELETE deletes it. The fourth operation, summarized as "Channel actions", also uses PATCH but on the longer `/actions` path, so the two PATCH calls are told apart by their paths. The operation IDs mix capitalization, as in `getChannelDetail` and `UpdateVideoChannel`.